LinkedIn Ads Skills by PaidSync.ai is a plugin listed in the Claude marketplace. It gives Claude a set of LinkedIn Ads skills built for LinkedIn Campaign Manager. According to its listing, those skills cover an account audit, a search for wasted spend by job title, seniority and company, a check of the Insight Tag and conversion tracking, the review and building of Lead Gen Forms, campaign building, and a recap of results.